"Compute, do not eyeball" is the first of two governing rules in root-cause-capa, the root cause investigation skill of Claude for Manufacturing. Under it, control limits, run rules and group comparisons are calculated in code, and the skill interprets the computed result. The skill's stated reason is that a claim that a process "was drifting," asserted from looking at a data file, is the first thing a quality manager will test and the fastest way to lose the room.